A job-posting writer for small businesses handles about 10 million input and 2 million output tokens a month on Claude Sonnet 4.6. Its owner assumes newer Sonnet versions must cost more per token.

They cost less. Claude Sonnet 5.6, Sonnet 5.5 and Sonnet 5 charge $2 for base input and $10 for output per million tokens. Claude Sonnet 4.6 charges $3 and $15, as do the retired Claude Sonnet 4.5 and Sonnet 4. At those token counts the month comes to $60 on Claude Sonnet 4.6 and $40 on the newer three, though Claude 4.7 and later models produce approximately 30% more tokens for the same text.

Claude Sonnet 5's $2 / $10 rate was announced at launch as introductory through August 31, 2026. It is now the standard price, and the increase to $3 / $15 scheduled for September 1, 2026 will not occur.